A newly hired quality supervisor opens the plant's defect dashboard for the first time and looks for last month's finished cases, unsure where anything sits.

She is viewing the Quality Register from the Claude for Manufacturing plugin, which tracks NCRs (nonconformance reports) run through the plugin. Its layout is fixed. After the banner, the content comes in this order:

1. Header counts for open, overdue and awaiting approval. Each count is printed from the records and has example rows below it.
2. The open items table.
3. Recurrence and supplier-caused flags.
4. Closed items, each with its close date, inside a collapsed `<details>` section.

The finished cases are therefore at the bottom, folded away until she expands them. The example rows under each header count follow a rule that applies to every page the plugin produces: every count has an example row.